**One-off middleware: outside or inside the client's chain?**

*I assumed that middleware added for a single Anthropic SDK call would jump to the front, since it's the most specific. True?*

It's the reverse. Every Anthropic SDK except C# puts middleware added for one request after the middleware that the client already has. Earlier middleware wraps later middleware, so the client's middleware ends up on the outside. Take a Python client with a logging function, plus a timing function added for one call:

```python
client = Anthropic(middleware=[logging_middleware])

message = client.with_middleware(timing_middleware).messages.create(
    model="claude-opus-5-6",
    max_tokens=1024,
    messages=[{"role": "user", "content": "Hello, Claude"}],
)
```

Here logging wraps timing: logging "before", timing "before", timing "after", logging "after". C# is the exception, because there you set an entirely new handler list for the request, and it runs in list order.